A music-licensing startup's agent searches a catalog tool whose replies can run to megabytes of track listings. The developer wants sessions to hold only about one megabyte of each reply and was about to write a trimming wrapper.

A self-hosted Claude Managed Agents server already has this control. `mcp.max_result_bytes` (environment variable `CMA_MCP__MAX_RESULT_BYTES`) is the most bytes of one MCP tool result that a session keeps, and the server drops everything past it. The default is `8388608`, which is 8 MiB. Setting it to `1048576` keeps the result to 1 MiB. The lowest permitted value is `1024`.

Raising the number doesn't make room for bigger replies. The server refuses any MCP response over 8 MiB even when the setting is higher, so a catalog query that returns more than that has to be narrowed.